**PKCE alongside `state` for mobile and SPA apps**

PKCE is the OAuth mechanism, built on a `code_verifier` and `code_challenge` pair, that protects against authorization code interception. The OAuth best practices of the Zoom plugin recommend combining it with the `state` parameter for mobile apps and single-page apps (SPAs). In that pairing, `state` handles CSRF (Cross-Site Request Forgery) protection. The Zoom plugin is a partner-built Claude plugin for Zoom integrations in Anthropic's knowledge-work-plugins GitHub repository.